Whenever Marcus, a finance operations lead, wants Claude's help, he exports data from one of his team's tools, saves a file, and pastes the contents into the chat. He would like Claude to work with those systems directly, and he also wants to stay the one who decides what Claude can reach.

Connectors in Claude Cowork address both wishes. A connector lets Claude work directly with a tool, and Claude is more powerful when it works with a person's systems this way. Marcus adds one connector for each tool he wants Claude to use, so three tools would mean three connectors. Permissions and access remain under his control. For a task such as SOX controls documentation, he connects the relevant tools during setup, before sending his prompt.